Sellers on a second-hand bicycle marketplace type their ads as free text, and the PHP backend asks Claude to pull out brand, frame size and price. At present the prompt pleads for JSON and a fragile parser cleans up whatever arrives.

Structured output, meaning a reply that follows a shape the developer defines, is the feature for this job. The Anthropic PHP SDK (`anthropic-ai/sdk`) supports structured output helpers through `StructuredOutputModel` classes, so the shape of an ad can be expressed as such a class.

Two clients are exceptions. Through at least SDK version 1.22.0, `MantleClient`, used for Amazon Bedrock, and `Foundry\Client`, used for Microsoft Foundry, don't take `StructuredOutputModel` classes. A marketplace that calls Claude through either of them describes brand, frame size and price in a raw schema instead of a helper class.